Text typed into a Claude project's name or description never reaches Claude, so context that Claude should use belongs in the project knowledge base or the project instructions of a classic project. The name and description are entered when the project is made. To get to that step, open claude.ai/projects (or click "Projects" after hovering over the left side of the account) and select "+ New Project" at the upper right.